**Memo to a new organization Owner: your part in keeping Claude Enterprise MCP tunnels running**

Welcome. As an Owner or Primary Owner, you open each tunnel's page from **Organization settings > Tunnels** in claude.ai. Here is what engineers will ask of you.

*Reading dates.* The page shows when the connect token expires, whichever certificate option the tunnel uses. It also shows when the certificate authority (CA) expires if the option is setup token or "Your own CA". For those two options, the server certificate's date is in the install. Under "Your own server certificate", our team sets the dates of both the server certificate and its CA.

*Interpreting the warning.* It appears 30 days before the last valid connect token or CA expires. Please don't read its absence as good news. The server certificate is outside its scope entirely. On a tunnel with several installs, one install's token or CA can approach expiry unannounced while another install's lasts longer.

*Starting early.* For a tunnel on "Your own CA", the CA has to be replaced more than 90 days before it expires. By the time the 30-day warning shows, that point has passed, so schedule the work from the CA's date instead.

*Revoking.* Every token and CA has a three-dot menu containing **Revoke**. Use it last. A tunnel can hold more than one connect token and more than one CA, so the engineers deploy the new credential first. Wait for their confirmation, and then revoke the old one.